**`read_only` compared with the Read-only label and read-only mode in Claude Tag**

`read_only` on a domain entry tells you whether the Claude Tag API refuses to update or delete that entry. Two other things share the wording but have no connection to it. One is Claude Tag read-only mode. The other is the **Read-only** label in claude.ai, which describes the methods that an entry allows. A domain entry is an allow or block entry in a Bundle, and the API that manages it is in beta for Claude Enterprise organizations only.